**A Claude Code skill that loads without its limits**

A deployment skill in Claude Code might declare `disable-model-invocation: true` so that Claude never triggers it automatically, and yet load with that restriction missing. Seeing the skill available doesn't confirm that the restriction took effect. One cause to check is the frontmatter block at the top of `SKILL.md`: Claude Code can load a skill minus such limits when the text between the `---` markers is invalid YAML.